A veteran investigator suspects that several clinics share owners and send patients back and forth, a pattern that no single billing check would reveal. The fraud-detection skill in Anthropic's Claude for Healthcare plugin looks for this in its third and last stage, Synthesize, which runs after the deterministic Detect stage and the per-finding Adjudicate stage.

Synthesize produces two things. One is provider narratives. The other is novel leads, which the skill's README calls "adversarially-verified" and illustrates with cross-detector patterns, ownership rings and referral loops.

The stage leaves a snapshot named `synthesized.json` in the run directory, next to the snapshots of the earlier stages. Like every output of the skill, a lead about an ownership ring is an indicator for the investigator to pursue and does not establish that fraud occurred.